**Give me the short version: steps between "EFS saved" and real users on the new workspace.**

For Enterprise Frontier Safeguards (EFS, in beta) on Claude Models on Google Cloud (Anthropic managed), leave traffic on your existing workspaces while you do this:

1. Send test requests with no sensitive data, using the new workspace's ID.
2. Confirm that a new object arrives under `safeguards-data/slab/` in your organization's folder of the bucket.
3. Wait 10 minutes from that first object, sending only test requests.
4. On the Claude Console's Workspaces page, select the workspace and verify that **Cases, transcripts** under **Data retention** shows your bucket.

Step 2 doesn't count if another workspace already sends data to that bucket. In that case, or if step 4 fails, talk to your Anthropic account team before sending real traffic.